**Choosing how to poll Managed Agents events in Python**

A developer who wants to poll a Claude Managed Agents session might reach for `requests` or `httpx` and build the HTTP calls by hand. Doing so means dealing with read timeouts that reset on every byte, which let a trickling response block forever. The recommended choice is the Anthropic SDK, installed with `pip install anthropic`, whose beta call `client.beta.sessions.events.list` fetches a session's events.